**When an application needs boxes on a 0 to 1000 scale from Claude**

Some applications store bounding boxes on a fixed scale, and it is tempting to put that scale into the prompt sent to the Claude API:

```text
Return bounding box coordinates between 0 and 1000.
```

Claude performs poorly on such requests for normalized coordinates. The better route splits the work in two. First the prompt asks Claude for each box as `[x1, y1, x2, y2]`, the top-left and bottom-right corners, measured in pixels. Then the application's code does the normalizing. Claude's strongest results come from explicitly requested absolute pixel coordinates.